When a draft returns with comments in the margin, the usual routine is to read a comment, edit the text, type a reply, and move to the next one. A contracts manager faces five such comments; down the hall, an analyst has one from a partner on an investment memo.

Both can hand the routine to Claude for Word, the Microsoft Word add-in for Pro, Max, Team, and Enterprise plans. It works through comment threads, editing the text that each comment is anchored to and replying with what it changed. The contracts manager writes, "Work through all five reviewer comments as tracked changes." The analyst writes, "Address the partner's comment on the Risks section."

Tracked changes are revisions that can be accepted or rejected in Word's native review pane, and they should always be reviewed before they are accepted.